**Design note: a Plugin retirement job for a Claude Enterprise organization**

*Scope.* The job retires organization-owned Plugins through the Claude Plugins API. That API exists for Claude Enterprise organizations only, not for Claude Platform (Claude Console) organizations or for organizations with HIPAA readiness enabled.

*Two stages.* Delete Plugin (`DELETE /v1/organizations/plugins/{plugin_id}`) is permanent, so the job does not begin there. In stage one, the Plugin's organization-wide installation setting is changed to `not_available`, which can be reversed. Group settings need attention in the same stage: they override the organization-wide setting for their members, so each one is removed or changed. Stage two, the actual deletion, runs after the Plugin's retirement has been approved by an administrator on our side.

*Credential.* For deletion the job holds an Admin API key with the `write:plugins` scope, which is what the endpoint accepts.

*Throughput.* The rate limit is 60 requests per minute per organization. It is one shared allowance, covering all Plugins API requests that create, change or delete something, and not a separate budget for deletions. If our publishing pipeline sends 20 such requests in a minute, 40 remain for this job and every other writer. We therefore send all of our Plugins API writes through one queue that stays under 60 per minute.

*Errors.* The job records the HTTP status and, when present, the value of `error.details.error_code`. Two codes are specific to Delete Plugin: `sandbox_egress_restricted`, returned with status 403, and `cmek_key_disabled`, returned with status 400. General HTTP errors can occur as well, so the handler has a default branch for responses that match neither code.